**Sharing one good setup with the whole company**

An admin at a design agency on a Team plan has a personal setup for Claude Code on the web that works well. She wants colleagues to be able to pick it too. She also notices that the company's shared setups cannot be edited from the Code tab.

These setups are called environments, and release 2.1.277 changed them for Team and Enterprise plans. The environment picker gained Personal and Organization sections, and admins can now share a personal environment with the organization. Since she is an admin, she can share hers.

The missing edit controls are intended. On those plans, organization environments open as a read-only summary from the Code tab. To change one, she goes to Admin settings → Cloud environments.